Some Claude Platform capabilities can be used ahead of their arrival in the standard API, including experimental features and new model capabilities. The mechanism that opens them to a developer is the beta header. As an example, someone who wants to run an agent in a cloud sandbox through Claude Managed Agents, currently a beta feature, turns it on by supplying `managed-agents-2026-04-01`.